Effort barely changes reply length on Claude Fable 5.2 and Claude Mythos 5.2. On these models the effort parameter, sent as `output_config.effort` in the Claude Messages API, is the main control for thinking depth, latency and cost, yet the replies come out about as long at one level as at another. To make replies longer or shorter, or to shift their tone, write the instruction into the prompt.